**Q: It's my own MCP server, so a wildcard in `allowed-tools` is the recommended way to permit its tools in my plugin's commands, right?**

No. The security practices in the plugin-dev mcp-integration skill for Claude Code say to pre-allow only the necessary MCP (Model Context Protocol) tools, each by its full name, and mark a wildcard such as `mcp__plugin_api_server__*` as the thing to avoid. The recommended form looks like this:

```markdown
allowed-tools: [
  "mcp__plugin_api_server__read_data",
  "mcp__plugin_api_server__create_item"
]
```

The same practices cover server URLs: always use secure connections, meaning HTTPS or WSS (secure WebSocket). `https://mcp.example.com/sse` is the correct form, and `http://mcp.example.com/sse` is not.